The `claude-api` skill is an open-source Agent Skill that equips Claude with reference material for building on the Claude API. Its supported languages are Python, TypeScript, C#, Go, Java, PHP, Ruby and cURL. Rust, Swift and C++ are unsupported languages. For a project written in one of those three, the skill provides cURL/raw HTTP examples.